**Questions and answers about Orshot in the Claude marketplace**

*What is Orshot's marketplace entry?*
It is a plugin. Its listing describes it in these words: "Make videos, social posts, carousels, ads and PDFs from Orshot templates, then post and schedule them."

*Which formats does it cover?*
PDFs, ads, carousels, social posts and videos are the five that the Orshot listing names.

*Where does the content start from?*
Orshot templates are the starting point for all five formats.

*Does the plugin stop once the content is made?*
No. The listing describes two stages: making the content comes first, and posting and scheduling it follow.

*What else does a user have to set up?*
The plugin works with the Orshot connector, a companion piece found at `https://mcp.orshot.com/mcp`. The listing's instruction for the connector is to "add it and sign in so the skills can design, render and post."

*What are the skills mentioned in that instruction?*
They are the parts of the Orshot plugin that carry out the work. Three actions are attributed to them, namely designing, rendering and posting, and the listing ties all three to the user having added the Orshot connector and signed in.